**Upgrade notes: assumptions that stopped holding in the Claude Agent SDK for TypeScript**

Some releases between 0.3.239 and 0.3.265 changed existing behavior. Host code written for earlier versions should be checked against each item.

**"`user_message_uuid` shows up once per turn."** This field names the user message that a reply belongs to. Version 0.3.265 changed it to be set on the first reply after each change of the message that a turn is answering. Code that reads it once and ignores later replies can attribute text to the wrong message.

**"A server in `added` is connected."** Version 0.3.257 changed `mcp_set_servers` to list an MCP (Model Context Protocol) server whose connection attempt throws under `added` too, with a `failed` row in `mcp_status`. Previously such a server appeared only under `errors`.

**"Agent tool calls send no heartbeat."** Also in 0.3.257, Agent tool calls began to emit the periodic `tool_progress` frame with `heartbeat: true`, like other long tools. A heartbeat frame never clears a `subagent_retry` indicator, so logic that clears the indicator on any progress frame needs an exception.

**"Reported cost leaves out the US-only multiplier."** Version 0.3.239 included the 1.1× US-only-inference (data residency) multiplier in `total_cost_usd` and `modelUsage.costUSD`. It applies when the response reports `inference_geo: "us"`. Remove any adjustment that the host made for it.

**"A result's totals describe the end of the turn."** For a result held back for background subagents in one-shot mode, 0.3.239 changed `total_cost_usd`, `duration_api_ms` and `modelUsage` to reflect the time of the result's release instead of the turn-end snapshot.